**The deciding factor for Tome in picking Claude over other models was the longer context window, correct?**

Not according to Ves Stoyanov, Tome's Head of AI. Stoyanov did credit the longer context window for handling a larger volume of input data, but ranked another advantage first. In Anthropic's case study on Tome, Stoyanov said: "Most importantly, the quality of the sales strategies Claude generated was higher— they were more coherent and actionable." Stoyanov concluded that for helping reps strategize how to approach target accounts, "Claude was the winner." The judgment reflects Tome's own evaluation, and the case study does not say which Claude version was tested.